Suppose a regional customer success leader at Asana opens the morning report, sees that one account is forecast to leave, and wants to know why. She also wants tomorrow's report to keep a detail that today's lacked.

The report comes from At-Risk Renewal, an AI agent that Asana's customer experience organization built to digest at-risk renewal tasks. Anthropic's September 29, 2026 article on Asana says the agent runs a global view first, then cuts by region, and pushes the digest automatically each morning to the Chief Customer Officer, the Chief Revenue Officer and every regional customer success leader.

Because the digest lands in a shared space, those leaders can ask follow-up questions, such as what the leading indicators were behind a particular account's churn forecast. They can also coach the agent to remember things for the next run, so the report improves each morning.